A junior engineer at a logistics firm kicks off a job to reorganize an agent's memory from last week's conversations. The reply shows no output and token counts of zero across the board, and he assumes the request silently broke.

Nothing broke. In the Claude API's Dreams API (beta, header `dreaming-2026-04-21`), a dream is an asynchronous job that rewrites a memory store using past sessions, and the response to `POST /v1/dreams` has `status` set to `pending`. A `pending` dream is waiting to start and has not yet read its inputs. For that reason its `outputs` array is empty and each count in `usage` is zero. He should keep polling the dream until `status` becomes `completed`, `failed`, or `canceled`. The `outputs` array also stays empty for a short time after the dream moves to `running`.